**Two of three conditions met: does the "no record of this CA" allowance still count?**

*Claude Enterprise MCP tunnel check. We lost a CA and never noted its fingerprint, but no running proxy could be serving it.*

It doesn't count. A certificate authority (CA) without a record, old or new, accounts for one certificate in the Owner's comparison only when all three hold:

- A case for an additional CA applies: a failed or unfinished replacement, a lost CA, a previously connected install printing nothing or a fingerprint missing from **Certificates**, or a return to the old CA.
- A running proxy might still serve that CA.
- You have no record of its fingerprint.

Your situation fails the second condition, so that CA accounts for nothing.